**Q: If I set `betas` on `anthropic_beta_tunnel_certificate`, I figure my list replaces whatever beta header it would normally send, so I'd have to add the MCP tunnels value back myself. Do I?**

You don't. The `anthropic_beta_tunnel_certificate` data source in the Anthropic Terraform provider (public beta) always sends `mcp-tunnels-2026-06-22` in the `anthropic-beta` header, whether or not you set `betas`. The `betas` argument is an optional List of String, and it is additive: its values are sent in addition to `mcp-tunnels-2026-06-22` and in addition to the provider's own `betas`. The header therefore combines the always-sent tunnels value, anything in the provider's `betas`, and anything you list on the data source itself.